A platform engineer at a telecom provider is deploying an agent that defends the network, and she is tempted to give it broad administrator rights so it can handle anything. Anthropic's Zero Trust for AI agents guide gives two reasons to build it differently.

The first is verified integrity. Attackers who compromise defensive agents gain powerful capabilities, so the guide says these agents should run in hardened environments with strong integrity verification. The second is limited blast radius, which constrains what a defensive agent can do. Even trusted defensive systems should operate with least privilege, and automated response capabilities should be scoped to specific actions with clear boundaries. The engineer drops the administrator rights, lists the exact actions the agent may take, and hardens the environment it runs in.